A product manager at a software firm is deciding whether to build AI agents into his product or leave customers to connect their own. He wants evidence of what users do when no built-in option exists. Notion's experience, told in Anthropic's customer story, offers one case. After a demo of agents working on a kanban board went viral, Notion customers began wiring up webhooks and custom servers to get Claude running inside Notion. Eric Liu, Product Manager at Notion, summed up what the team observed: "We saw that customers were willing to jump through hoops to have a native experience of agents within Notion, and Claude was the one people wanted most." Notion responded by integrating Claude Managed Agents, Anthropic's APIs for cloud-hosted agents, so users could delegate tasks without leaving Notion. The preference for Claude is Liu's account of Notion's customers.